To see what competitors are running, or to look for new ad angles, a user of the PaidSync plugin for Claude has a skill that works from Meta's Ad Library. Given named competitors, it reads their ads there and sorts them into groups by theme. Requests for competitor ads or Ad Library research go to it as well. The skill is called `competitor-ads-scan`.